"The filter is broken," writes a developer on a parking-permit chatbot. He typed a list command with a field selector and a cap of ten, and got a browsable screen showing everything.

Nothing is broken. When `--format` is omitted at a terminal, list and retrieve commands of the Anthropic CLI (`ant`) open `explore`, an interactive TUI (a text interface inside the terminal). Before `ant` 2.17.0, `stream` does the same. On lists and streams, `explore` ignores three flags: `--transform` (a GJSON path applied to the response), `-r` (print strings unquoted) and `--max-items` (cap the total results).

For a list, passing `--format json` makes those flags take effect:

```sh
ant beta:agents list --transform '{id,name,model}' --max-items 10 --format json
```

To watch a live `stream`'s events as they arrive, he would pass `--format yaml` without `-r`.